**Telling that the key itself is bad**

Viktor suspects that a colleague revoked the key for their retail team's self-hosted Agent Proxy, which serves Claude Code runners, but he wants evidence before changing anything. `/readyz` answers 503 and heartbeats are refused with 401 or 403, so he runs `claude self-hosted-agent-proxy doctor` as the proxy's account and reads the `API:` line.

Any of these messages shows that the Agent Proxy key is wrong, expired, revoked, or not recognized:

* `refused the agent proxy key`
* `this key doesn't match our records`
* `refused to trade the agent proxy key`, when the reason is a revoked key or token or an unrecognized key

For the third message, the reason is the text after `deleted or different environment:`. In each case Viktor replaces the Agent Proxy key, then restarts the proxy.